An owner at an architecture firm approves a colleague's connector ask in claude.ai, then refreshes the internal status page that a developer built. The page still shows the ask as waiting, and she messages the developer to report a bug.

The status page reads List Connector Requests (`GET /v1/organizations/connector_requests`), which returns Connector Requests, each gathering members' asks for one connector in claude.ai's connector directory. A recent decision or block change may not show in reads right away. This holds whether the change was made through the Connectors API or in claude.ai. An unchanged `status` moments after her approval therefore does not mean that the approval failed, and the developer can have the page read again later.

The Connectors API is in beta, requires the header `anthropic-beta: ce-connectors-2026-09-16` on every request, and is available to Claude Enterprise organizations only.